"What is each of these supposed to give back?" asks a developer wiring Claude to a hotel's front-desk software. He has subclassed `BetaAbstractComputerToolset20260801`, the TypeScript SDK's beta class for the computer use tool, and needs the method shapes.

Each tool is a `protected override async` method receiving `(ctx: BetaToolsetCallContext, input)`. `screenshot` resolves to a `BetaScreenshotResult` holding a base64 PNG and its `mediaType`. `cursor_position` resolves to `{ x, y }`. Actions such as `left_click` and `key` return `Promise<void>`, and after `left_click` Claude reads "Clicked." He must write tools as methods, never as arrow-function fields. Below, `this.display` is his own desktop wrapper.

```typescript
protected override async screenshot(
  ctx: BetaToolsetCallContext,
  input: BetaComputerScreenshotInput
): Promise<BetaScreenshotResult> {
  return { data: await this.display.pngBase64(), mediaType: "image/png" };
}

protected override async cursor_position(
  ctx: BetaToolsetCallContext,
  input: BetaComputerCursorPositionInput
): Promise<BetaComputerCursorPositionResult> {
  const { x, y } = await this.display.cursor();
  return { x, y };
}
```